# Questions and answers: Claude Code's built-in mods

**What is a built-in mod, and where do I see mine?**
A mod is a plugin whose hooks run inside Claude Code, and some of Claude Code's own features are built that way. Run `/plugin` and go to the **Built-in** tab, or the **Installed** tab before v2.1.333.

**Why does the `mods active` line in `/plugin` not count them?**
That line leaves built-in mods out.

**What loads my `AGENTS.md` file?**
`cc-plugin-agents-md` loads it as project instructions. The mod is on in every session apart from those that can't read `AGENTS.md`. To stop it, disable it in `/plugin` or choose which instruction files load.

**Is there built-in help for writing a mod?**
Yes. `cc-plugin-plugin-authoring` supplies Claude with the `plugin-authoring` skill. It stays on unless Anthropic has remotely turned installed mods off, and you can disable it in `/plugin`.

**Why have I never seen a "You should know" note?**
`cc-plugin-you-should-know` is off until you turn it on. Once on, a side agent shows a note above the prompt when it finds something you might have missed. Disable it in `/plugin` to stop the notes.

**Can Claude Code draw charts?**
`cc-plugin-easel` gives Claude a tool for drawing charts. It can also chart MCP results automatically when they arrive in a supported time-series format, such as a Prometheus range query result. It is on only in sessions that meet its requirements, which include a claude.ai subscription sign-in, macOS or Linux outside WSL, and Claude Code v2.1.321 or later (v2.1.326 or later for Team and Enterprise).

**Can I keep the chart tool but lose the automatic charts?**
Turn off **Auto charts** in `/config`. Disabling the mod in `/plugin` turns off the whole thing.